A portfolio analyst at a firm that custodies with Schwab often needs detail on a balance, a position or a transaction. She wants to see whether Claude's link to Schwab's advisor data has tools named for that kind of lookup.

The Schwab Advisor Services connector for Claude, which offers read-only access to Schwab Advisor Center information, has nine tools whose names contain `get`:

```
schwab-as-get-account-holders
schwab-as-get-balances-detail
schwab-as-get-move-money-activities
schwab-as-get-object-status-events
schwab-as-get-positions-detail
schwab-as-get-standing-authorization-detail
schwab-as-get-statuses
schwab-as-get-tax-withholding-elections
schwab-as-get-transaction-detail
```

Four of the names end in `detail`, covering balances, positions, standing authorizations and transactions, so her three subjects all appear. The other five name account holders, move money activities, object status events, statuses and tax withholding elections. She asks her questions in plain language, and the connector respects the data access permissions her firm has established.